A developer of a desktop chat application says her program isn't a server and so has few places where outside data gets in. A colleague suggests checking that belief against a systematic list.

The Early Reachability Audit in the Claude Security plugin for Claude Code inventories these entry points in its first step:

- network listeners and their message handlers
- IPC endpoints
- inputs processed automatically on arrival
- for client or agent software, the paths that run on receipt without victim action

The inventory also covers entry points that exist only under some configuration, such as a listener that an option starts, because the audit computes reachability regardless of configuration.

The last list item fits her case. In client software, message receipt, auto-decoded media, previews and background sync can run parsers without the victim opening anything. The audit later traces forward from each entry point on the list.